**Updates for marketplace plugins kept in their own repository**

An update to a plugin that has its own git repository doesn't reach Claude Desktop on 3P devices just because it was pushed. When a plugin marketplace lists a plugin from another repository, devices receive the pushed change only after one of three events: the marketplace itself changes, a user refreshes the marketplace, or a user updates the plugin.